Whichever of four package managers a JavaScript repository expects, whether Bun, pnpm, Yarn or npm, an agent in a `cloud` environment of Claude Managed Agents (beta) finds it installed. The runtime deserves a check, though: typing `node` gives version 22 by default. When the work calls for version 24, the agent sources a script that switches the shell it is currently using:

```bash
source use-node-24
```